S3 lifecycle rules handle cleanup in an EFS customer-owned storage bucket (Enterprise Frontier Safeguards, in beta), and the setup file creates them. Old versions under `slab/` and `media/` are deleted after 3 days. Incomplete multipart uploads are stopped after 7 days. Inventory reports expire after 14 days. Leftover delete markers are removed as well.